Someone who has query results or a DataFrame and wants a chart from them may also need help choosing a chart type that suits a trend or a comparison. The output might be a plot for a report or presentation, or an interactive chart that supports hover and zoom. Anthropic covers these needs with create-viz, a skill that produces publication-quality visualizations in Python. It ships in the Data Analyst plugin within the GitHub repository anthropics/knowledge-work-plugins.